`verifyCitation` is a single-citation check in Scholar Sidekick, a plugin listed in the Claude marketplace. It resolves the record at the cited identifier and cross-checks the cited title against that record. The purpose is to detect the AI-driven citation fabrication pattern documented by Topaz et al. (Lancet 2026). According to the plugin's listing, the dominant form of that pattern is a real DOI paired with an invented title.